The designer of a cryptic crossword coach sketched a panel where Claude's reasoning scrolls by live while a solver waits. In testing with Claude Opus 5.6, the panel stays empty during the wait and fills only afterward.

That timing is expected. A thinking summary is the readable version of Claude's reasoning, requested in the Messages API by setting `display` to `"summarized"` inside `thinking`. It can be shown in a stream. On Claude Opus 5.6 and Claude Sonnet 5.6, though, the summary arrives after the reasoning ends, so it cannot fill the waiting time on those two models.

Thinking titles suit that moment. They are the feature for showing a short status line while Claude thinks. The coach can display a title during the wait, then place the summary in the panel once it arrives.